Grace has one leftover test space to retire and no wish to write a program for it. A single terminal command would suit her.

The Claude API's Archive Workspace endpoint can be called with curl at `api.anthropic.com`. She sets `WORKSPACE_ID` to the ID of the Workspace and `ANTHROPIC_API_KEY` to her key, then runs:

```bash
curl https://api.anthropic.com/v1/organizations/workspaces/$WORKSPACE_ID/archive \
    -X POST \
    -H 'Content-Length: 0' \
    -H 'anthropic-version: 2026-10-21' \
    -H "Authorization: Bearer $ANTHROPIC_API_KEY"
```

The request is a POST with an empty body, which the header `Content-Length: 0` declares. The key travels as a bearer token in the `Authorization` header, and `anthropic-version` is set to `2026-10-21`. When the call succeeds, Grace sees HTTP 200 with the Workspace object as JSON.